**File-based managed settings in Claude Code**

File-based managed settings deliver an organization's Claude Code policy as `managed-settings.json` in a system directory on each machine, for example `/etc/claude-code/managed-settings.json` on Linux and WSL. Claude Code reads the policy at startup and reloads it when a file changes. This mechanism suits machines without MDM (mobile device management), Linux hosts, and images that you build yourself.